**The spec sheet for Claude Opus 4.7 has two cutoff rows. Are they different dates, and what does "reliable" mean there?**

For Claude Opus 4.7 the two rows carry the same date: the reliable knowledge cutoff is January 2026, and the training data cutoff is also January 2026. The reliable knowledge cutoff is the date through which the model's knowledge is most extensive and reliable. Neither should be confused with the release date, which was April 16, 2026. If your application depends on more recent built-in knowledge, note that Claude Opus 5.6, the current Opus model, has a reliable knowledge cutoff of October 2026.